**Q: I negotiate deals over email all day. What should I not hand over to Claude for Outlook?**

Claude for Outlook can draft, summarize, and triage for you, but it is not recommended for these uses:

* **Client-facing or counterparty correspondence you haven't read.** Read the draft first. It lands unsent in Outlook's compose pane so that you can.
* **Replacing your judgment.** Triage can sort unread mail into what needs you, what Claude can handle, and what is noise, but you still decide which emails matter and how to handle a relationship.
* **Mailboxes containing privileged or regulated data**, unless appropriate organizational controls are in place.

Unattended sending is also not recommended.